**Q: No Configure button on the Programs page. Did something break?**

Probably not yet. Make sure the Claude Console has the organization that carries your customers' traffic selected, then open platform.claude.com/settings/programs. A **Configure** button on **Enterprise Frontier Safeguards** is the sign that the organization has access to Enterprise Frontier Safeguards (EFS). If it's absent, reload the page after a few minutes, and if it stays absent, check the cases that need another step. One more check applies before you continue: if this organization has, or ever had, EFS only for your own use, your Anthropic account team must confirm that you can offer it to customers. Companies without an account team contact the Anthropic sales team.